The advisor model's policy decides whether advice in a Claude Managed Agents (beta) session is readable by the client. It mirrors the result variants of the advisor tool on the Messages API: a model that returns plaintext there delivers readable text content in a session, and one that returns redacted results there is redacted here too. `claude-opus-4-8` is a plaintext advisor, valid only when the agent's own model is `claude-opus-4-8` or below. Under either variant, the advisor's thinking is never surfaced.